Grace looks after a nightly job that tests her company's Claude Code plugin. This morning the job failed, yet every score in the saved JSON meets the bar she set. Her script keeps only standard output.

She needs the other stream. When every case scored at or above `--threshold` and `claude plugin eval` (Claude Code v2.1.269 or later) still exits 1, a line on stderr names the cause, even under `--json`. Grace can keep it like this:

```bash
claude plugin eval . --json 2> eval-stderr.txt
```

One possible cause is a case file that failed to load. Another is runs that ended on an API error, such as a rate limit or plan usage limit. From v2.1.299, those runs score 0 without grading. Baseline runs, made without the plugin, count toward that failure too, so every case can pass while the command fails.